**Naming the thing that comes back**

Hana maintains the data models for a retail company's infrastructure dashboard. She has been storing the response from an Anthropic key lookup as an untyped blob called "key info", and a reviewer asks her what the blob really represents and who owns it.

The lookup is the Claude API's Get External Key endpoint, `GET /v1/organizations/external_keys/{external_key_id}`, and its return value is an `ExternalKey` object. That object is a CMEK external key config belonging to the caller's organization. Hana can rename her type to `ExternalKey` and file it under the organization in her dashboard, since these configs are organization-scoped and workspaces attach to them. In an example response, the object identifies itself with `"type": "external_key"` and carries an `id` such as `"ekey_01SDCCSbTxrXDpWc1phhtcfK"`.